An agency analyst is comparing search plugins for his team and needs specifics for his notes: how many separate actions each one gives Claude, and whether there are named ones for search terms, results pages, whole sites and single pages.

The OpenRush plugin for Claude lists 24 tools on its Claude marketplace page. Seven of them bear on his question:

- `research_keywords`
- `inspect_keyword`
- `inspect_serp`
- `inspect_domain`
- `inspect_page`
- `inspect_search_visibility`
- `audit_site`

Two of these names refer to keywords, and `inspect_serp` refers to a SERP, a search engine results page. The names `inspect_domain` and `inspect_page` refer to a domain and a page. OpenRush is described on its listing as SEO and competitor analysis with live search data, covering keyword research, rank tracking, gap analysis and site audits. He records 24 as the total and copies these seven names exactly.